**HIPAA readiness toggle vs. a signed BAA: which one actually blocks EFS on Claude Platform on AWS?**

HIPAA readiness is the blocker. An organization that has HIPAA readiness turned on can't get Enterprise Frontier Safeguards (EFS, in beta), and the exclusion runs the other way too: EFS access needs Anthropic's record that the organization doesn't process protected health information (PHI), and that record rules out HIPAA readiness.

A Business Associate Agreement (BAA) with Anthropic doesn't, on its own, stop you from using EFS on Claude Platform on AWS. It doesn't cover EFS either, so never send PHI to an EFS workspace. If the company has Legacy Zero Data Retention in addition to the BAA, EFS goes in a new organization.